**New VM for the Agent Proxy. Default cloud account attached. Fine?**

Change it. The VM that hosts Claude Code's self-hosted Agent Proxy (public beta) shouldn't run under the cloud's default account. You have two acceptable choices. The first is to give the VM no cloud identity at all. The second is to give it a dedicated identity, belonging to that VM, that holds only what the proxy needs.

Keep in mind that the proxy's cloud identity counts among the identities sessions can use, along with the runners' identity and credentials in bundles or the secrets file. Its rights need the same limits as those, so it must give sessions no route to the proxy's machine, disks, or secrets.